A portfolio manager reading a colleague's draft cannot find a single spreadsheet tab behind the dashboard of operating figures, and also wants to see the optimistic and pessimistic cases. In the initiating-coverage skill from Anthropic's anthropics/financial-services repository, Task 4 (Chart Generation) explains both.

No single tab exists for chart_13 Operating Metrics because it draws on multiple tabs of the Task 2 financial model, namely Income Statement and Cash Flow. chart_14 Scenario Comparison has one origin: the Scenarios tab, which holds the Bull, Base and Bear cases.

These two required charts make up the report's Scenario Analysis group. Before charting starts, the Task 4 checklist asks whether operating metrics are available for chart 13 and whether the Bull/Base/Bear scenario analysis is complete for chart 14. If Task 2 is missing, it has to be completed first.